A user who says "consent in lieu", "UWC", "board consent", "unanimous consent" or "written consent" is making the kind of request that one skill in Anthropic's corporate-legal plugin is intended to handle. So is a user who uses none of those phrases but describes an action requiring the board's approval with no meeting held. The skill is written-consent, from the anthropics/claude-for-legal repository, and what it takes as its argument is a description of the action that needs board approval.